**`A result arrived.`: when to use it**

`A result arrived.` is the `content` that Anthropic recommends for answering a wait call (Claude's call to `wait`) when the message carries a late result, running or final. The Claude API doesn't check the wording. The answer is an ordinary `tool_result` in the next `user` message and can't be a running result (`"status": "running"`). Late results, the later output of async calls on supporting models, go in that message too.

```json
{
  "role": "user",
  "content": [
    { "type": "tool_result", "tool_use_id": "toolu_02", "content": "A result arrived." },
    { "type": "tool_result", "tool_use_id": "toolu_01", "content": "227 passed, 1 failed: test_login" }
  ]
}
```